**Does a Go tool handler for Claude receive raw JSON that I have to unmarshal myself?**

No, the input arrives as a typed value. With the beta tool runner in Anthropic's Go SDK, you pass a name, a description and a handler to `toolrunner.NewBetaToolFromJSONSchema`. The handler takes a `context.Context` plus your own input type, here `SearchDocumentsInput` with a `Query` field, and returns an `anthropic.BetaToolResultBlockParamContentUnion` and an `error`.

```go
searchDocuments, err := toolrunner.NewBetaToolFromJSONSchema(
	"search_documents",
	"Search documents for relevant information.",
	func(ctx context.Context, input SearchDocumentsInput) (anthropic.BetaToolResultBlockParamContentUnion, error) {
		return anthropic.BetaToolResultBlockParamContentUnion{
			OfText: &anthropic.BetaTextBlockParam{Text: "Results for " + input.Query},
		}, nil
	},
)
if err != nil {
	log.Fatal(err)
}
```

The constructor has two return values, the runnable tool and an error, so check `err` before handing the tool to a runner.